`anthropic_beta` is the request-body array that carries the progress updates beta on Amazon Bedrock (bedrock-runtime). Progress updates are Claude's short notes between tool calls, shown when `thinking.display` is `"updates"`. The relevant part of the JSON body looks like this:

```json
{
  "anthropic_beta": ["thinking-display-updates-2026-08-18"],
  "thinking": {"type": "adaptive", "display": "updates"}
}
```

On this platform the beta covers nine models: Claude Fable 5.2, Mythos 5.2, Fable 5.1, Mythos 5.1, Fable 5, Opus 5.6, Opus 5.5, Sonnet 5.6 and Sonnet 5.5.